**The pigeonhole exit in math-olympiad**

The pigeonhole exit is the math-olympiad skill's rule for stopping verifier voting once the outcome is decided, and it is kept at all model tiers: Haiku, Sonnet and Opus. Cost is not the reason. The skill's file `model_tier_defaults.md` states that once this condition holds, the remaining votes carry no information however they land:

```
inflight >= confirm_needed + refute_needed - 1
```

Launching those votes anyway would be "pure latency." The skill is a competition-math plugin for Claude Code in anthropics/claude-plugins-official.